Gustavo administers build servers and wants a record of every tool that his Claude Code agent runs. He attached a logging function to the moment after a tool finishes, then noticed that failed commands never appeared in the log.

The Python Agent SDK splits the life of a tool call across separate hook events, which are moments when it calls his code. `PreToolUse` is called before tool execution. `PostToolUse`, the one he chose, is called after a tool call succeeds. A failed execution triggers `PostToolUseFailure` instead. A fourth event, `PermissionRequest`, is called when a permission decision is needed.

To log outcomes both ways, Gustavo hooks `PostToolUse` and `PostToolUseFailure`. To log attempts before they run, he adds `PreToolUse`, and `PermissionRequest` shows him when the agent needed a permission decision.